# The Claude Science desktop app on macOS: status, launch and updates

The standalone Claude Science desktop app has closed, and Claude Science is now part of Claude. Access to the app ended on December 16, 2026, or January 8, 2027 for Enterprise, and the app is no longer offered for download. Saved work isn't deleted when access ends. It can be added to Claude at claude.ai/move-claude-science. The rest of this passage describes how the old app behaves on a Mac where it is already installed.

The app starts from the Dock or the **Applications** folder. Its first launch takes a few minutes, because it sets up its runtime and its starter Python and R environments before showing anything. It then opens a new tab in the default browser. When no tab appears, clicking **Claude Science** in the Dock is the remedy. Sign-in used a Claude account, and anyone who had used the app before signed in with that same account.

A Mac copy can appear in one of two forms, a browser tab or a window of its own. Installing an update from inside Claude Science can switch it from the tab to the window, and the two forms update differently:

- **Browser tab.** The app checks for updates in the background and shows **Update available** once one is ready. Choosing **Restart to update** installs it.
- **Own window.** The app downloads updates by itself and installs them when you quit. To check immediately, choose **Claude Science > Check for App Updates…** in the menu bar.